A sales engineer has client meetings in Berlin and Dubai next quarter, with a spare afternoon in each. She would rather follow a knowledgeable guide than wander alone, and since her meetings often move, she cares about how bookings are handled.

The GetYourGuide plugin, found in the Claude marketplace on claude.com, names both of her cities. Its listing advertises expert-guided tours "in cities like Paris, Dubai, New York, Berlin, and beyond", so the four named places are examples and not the whole set. GetYourGuide also says the tours come with insider access and flexible booking options; the second claim is the one that bears on her shifting calendar. She can add the plugin by opening GetYourGuide's marketplace page and selecting "Add to Claude".